**Q: My Claude Agent SDK logs are a mix of exception names like `CLINotFoundError`, `ProcessError` and `CLIJSONDecodeError`. Is there some way to sort these into categories so I know where to start?**

Yes. In the Claude Agent SDK, this family of symptoms falls under four problem areas: CLI startup, CLI process exit, large tool calls and results, and structured outputs. "CLI" here means the Claude Code command-line program that the SDK runs.

The symptoms in the family are `CLINotFoundError`, `CLIConnectionError`, `ProcessError`, `Claude Code process exited with code N`, `Claude Code returned an error result`, `CLIJSONDecodeError`, and a `structured_output` value that comes back as `None`. When you see one of them, ask whether the CLI failed to start, whether it exited, whether a tool message was too large, or whether structured output went missing.